# Troubleshooting: `KeyError: 'workspace_id'` in a Claude API webhook handler

**Symptom.** A Python function that processes event data from the Claude API's beta webhooks works for session, vault and memory store events, then fails on a few others:

```python
def log_event(event_data: dict) -> None:
    print(event_data["type"], event_data["workspace_id"])  # KeyError for some types
```

**Cause.** Seven event types about external keys, External Storage and user profiles have `organization_id` but no `workspace_id` field.

| `type` | Object type | Resource fields |
|---|---|---|
| `external_key.failed` | `BetaWebhookExternalKeyFailedEventData` | `external_key_id` |
| `external_key.recovered` | `BetaWebhookExternalKeyRecoveredEventData` | `external_key_id` |
| `external_storage.failed` | `BetaWebhookExternalStorageFailedEventData` | `external_storage_id` |
| `external_storage.recovered` | `BetaWebhookExternalStorageRecoveredEventData` | `external_storage_id` |
| `user_profile.enforcement_action_opened` | `BetaWebhookUserProfileEnforcementActionOpenedEventData` | `enforcement_action_id`, `user_profile_id` |
| `user_profile.enforcement_action_resolved` | `BetaWebhookUserProfileEnforcementActionResolvedEventData` | `enforcement_action_id`, `user_profile_id` |
| `user_profile.program_status_updated` | `BetaWebhookUserProfileProgramStatusUpdatedEventData` | `user_profile_id` |

Besides the fields in the table, each of the seven has `type`, `organization_id` and `id`.

ID prefixes help identify a failing payload in a log. An `ekey_...` value names an external key that stopped working or works again. An `estrg_...` value names an External Storage whose bucket failed Anthropic's check or passes it again. An `enac_...` value names an enforcement action on a user profile that was opened or resolved. In the program status event, `user_profile_id` is the user profile that triggered the event.

**Fix.** Treat the workspace as optional:

```python
def log_event(event_data: dict) -> None:
    print(
        event_data["type"],
        event_data["organization_id"],
        event_data.get("workspace_id"),
    )
```

**Avoid.** Substituting `id` as the resource key is a poor repair, because `id` is deprecated in favor of the field named for the event's resource.